# Worked example: what you send and what comes back in `match` and `target`

An administrator wants a pipeline's JWTs to be exchangeable for Claude API access tokens with the `workspace:developer` scope. She creates a federation rule by sending this body to `POST /v1/organizations/federation_rules`, authenticated with an OAuth access token that has the `org:admin` scope:

```json
{
  "issuer_id": "fdis_01SDCCSbTxrXDpWc1phhtcfK",
  "match": {
    "claims": {
      "event_name": "push",
      "ref": "refs/heads/main",
      "repository_id": "123456789",
      "repository_owner_id": "987654321"
    }
  },
  "name": "prod-deploy-pipeline",
  "oauth_scope": "workspace:developer",
  "target": {
    "service_account_id": "svac_01SDCCSbTxrXDpWc1phhtcfK",
    "type": "service_account"
  },
  "workspace_id": "wrkspc_01AbCdEfGhJkLmNpQrStUvWx"
}
```

**The `match` object.** She fills in only `claims`, which is enough, because a rule needs at least one of `claims`, `condition` or a `subject_prefix` that is more than a wildcard; `audience` alone would not qualify. Both IDs made of digits sit in quotation marks, since `claims` compares string-valued claims only. In the response, `match` has four fields: `audience`, `claims`, `condition` and `subject_prefix`.

**The `target` object.** Two fields say whom the minted tokens act as: the `svac_` ID of a service account and the type `service_account`, currently the only kind of target. The response's `target` has `service_account_id` and `type` plus a third field, `service_account_name`. That field is the display name at read time, so she leaves it out of the request; a written value would be ignored.

**The remaining choices.** She supplies `workspace_id` because it is required unless `applies_to_all_workspaces` is true. She omits `token_lifetime_seconds`, so the default of 3600 seconds applies, subject to the cap of `max(60, min(this value, 2 × remaining assertion validity))` seconds.